An astronomy club's planner builds a year-long observing table with Claude Fable 5.1 at `xhigh` effort. Its developer wants careful thought about the inputs, but not a table composed twice, and "think less" seems too blunt.

Anthropic's long-output note, appended to the end of the user message at `xhigh` or `max` effort, divides the labor. Reasoning space is for understanding the request, checking inputs, and settling structure and hard decisions; output space is for writing. This holds for multi-section documents, large tables or datasets, and complete code files. After opening sentences about the shared `max_tokens` limit, the note says:

```text
Composing an entire output or deliverable in full as reasoning and then again as a reply would double the length of the turn without improving the result, so don't do that.

Instead, when the person has asked for a long or effort-intensive deliverable such as a multi-section document, a large table or dataset, or a complete code file, spend extra effort on understanding the request, checking the inputs the answer depends on, settling the structure and other difficult decisions, and otherwise using the reasoning space to reason and the output space to write an output. Usually it is not needed to draft an output multiple times.
```